**Admin here. How do I stop the widget of a user's own local MCP server from calling one specific tool?**

Block the tool in your organization's settings. Claude Desktop on 3P refuses any call from a user-added local server's MCP App (the interactive widget shown in place of a plain-text tool result) to a tool that the organization's settings block. One way to do this is to list the tool in the `disabledBuiltinTools` key, using this name pattern with the server's name and the tool's name filled in:

```
mcp__<server>__<tool>
```

Don't rely on the user's own switches for this. From Claude Desktop 19.28495.1, in a Code session on the device or in WSL, the widget can call a tool that the user turned off or set to **Blocked** for Claude.